**Time unit rule for routings and actuals**

The time unit rule in Claude for Manufacturing's data-consolidate skill tells Claude where to find the unit for times in a routing or operation actuals file. The unit is read from the header, such as `setup_hours` or `run_min_per_unit`, or from a unit column. It is never inferred from the size of the number, since a value like 0.12 is a plausible run time in hours and also in minutes. Where a file declares no unit, the unit is set to `undeclared` and the row is flagged.